**Q: My schema passes our own validator, so it should be ready for Claude structured outputs as is. Correct?**

Not necessarily. Structured outputs make Claude's response follow your JSON schema, and a raw schema needs three edits before it goes into `output_config.format`:

1. Set `additionalProperties` to `false` on every object in the schema, nested ones included.
2. Take out features that structured outputs don't support. Leaving one in gets you a 400 error from the Claude API.
3. Delete keywords that JSON Schema doesn't define. OpenAPI's `nullable` is one example.

A nested object after the first edit looks like this:

```json
{
  "type": "object",
  "properties": {
    "contact": {
      "type": "object",
      "properties": {"email": {"type": "string"}},
      "required": ["email"],
      "additionalProperties": false
    }
  },
  "required": ["contact"],
  "additionalProperties": false
}
```